# Troubleshooting: My Custom Connector Won't Connect, but the Server Works from My Laptop

**Symptom.** You added a remote MCP (Model Context Protocol) server to Claude as a custom connector. You can reach the server from your own computer, but Claude fails to connect.

**Why a test from your laptop isn't enough.** Claude opens the connection from Anthropic's cloud infrastructure, not from your device. That is the case on every Claude client, including claude.ai, Claude Desktop, Cowork, and the mobile apps. Claude Desktop and Cowork run on your computer, but remote connectors are configured and brokered through your Claude account, so the request still leaves from Anthropic's servers.

**Check 1: Is the server publicly reachable?** Unless your organization connects it through an MCP tunnel, the server has to be reachable over the public internet from Anthropic's IP ranges. A server on a private corporate network, behind a VPN, or blocked by a firewall won't connect without a tunnel, however well it responds to your own machine.

*Fix:* allowlist Anthropic's IP addresses in your firewall so that inbound connections from Claude reach the server. Anthropic publishes the current ranges.

**Check 2: Does the URL name a port?** The server must answer on 443, the standard HTTPS port. Claude can't connect to a URL that specifies any other port:

```
https://example.com:8443/mcp
```

*Fix:* make the server reachable on port 443 and use a URL without the custom port:

```
https://example.com/mcp
```